The Refusals and fallback documentation on Claude Platform is where Anthropic sends developers who use Claude Fable 5.2 (`claude-fable-5-2`) and need to deal with classifier refusals. It covers two tasks: handling the refusal, and retrying on another Claude model. That retry is the fallback pattern. The request goes to a different Claude model after the refusal on Claude Fable 5.2.